Deleting the customer's stored Claude API key, and telling them you did so, comes last when you stop running their traffic on that key. Two steps precede it. The customer has to be linked, with their `connection_id` saved on your side. Your back end then has to bill their requests as your operator service account in place of the key, with `billing_policy` carrying `bill_to: "user_profile"`. Together these steps move a customer to Linked billing, which is part of the Claude Platform OAuth beta.